Some parts of building a skill are skipped on Claude.ai, such as benchmarking and blind comparison, but producing the installable `.skill` file is not one of them. Packaging needs only two things, Python and a filesystem, so it can be done on Claude.ai, with the user downloading the result, and in Cowork as well. The script with these small requirements is `package_skill.py`, part of the skill-creator skill in anthropics/claude-plugins-official.